One stubborn concurrency bug needs Claude to work harder than usual, but Aiko does not want that level to stick for tomorrow's routine edits. Her habit has been to raise it, then try to remember to lower it again.

Claude Code 2.1.257 (September 1, 2026) added a shortcut for this case. In `/effort`, the command for choosing the effort level, pressing `s` changes effort for the current session only, the same way `s` works in `/model`.

Two related changes in that release concerned the default-effort hold that applies to a new model. The `--effort` flag was changed to lift that hold for the one session only rather than permanently. An effort picked on claude.ai for a Remote Control session also began to apply during the hold.